**Hi! My test cases for a Claude support bot are whole conversations with several back-and-forths, and I don't know what a "score" should attach to. Any default?**

Yes: grade the conversation outcome, unless you explicitly want per-turn scores. With multi-turn input you have to pin down the unit of grading, and there are three candidates:

1. Only the final response.
2. Every assistant turn, each judged independently.
3. The whole trajectory.

Outcome grading is the default because independent turn scores can mislead. A reply that follows from an earlier wrong turn can still look fine in isolation and get marked good. Settle this choice while you're defining what an eval input is for the bot.